Every Monday, a customer support lead and her team produce the same weekly report, and each person explains the steps to their AI assistant a little differently.

Anthropic's Claude Cowork Product Guide points to skills for this kind of work. It describes skills as pre-written playbooks for common deliverables and team workflows, and it says they materially improve output quality. Its recommendation is to use skills early and often with Claude Cowork.

The guide adds a suggestion for teams: if a team has recurring workflows, it should consider building a custom skill for them. The Monday report is such a workflow, since the team repeats it every week. The support lead can start using existing skills for common deliverables now and consider building a custom skill that captures how her team prepares the report.